**Where plugin eval results go, and whether the report is published**

After `claude plugin eval` tests a Claude Code plugin, `aggregate-result.json` and `report.html` land in `<eval dir>/results/<timestamp>/` unless you pick another folder with `--output-dir <dir>`. Publishing the HTML report is a separate choice. To make sure it stays on the local machine, as in a CI job, pass `--no-publish`. Some runs keep it local by default, for instance one launched by a Claude Code session; to publish in that case, pass `--publish-report`. Plugin evals need Claude Code v2.1.269 or later.